To collect the complete history of a long-lived skill, a data analyst called Mei tried asking the Claude API for "page 2" and "page 3" by number, and she had no reliable way to tell when to stop.

Paging on the List Skill Versions endpoint, `GET /v1/skills/{skill_id}/versions`, works with tokens. Every response carries a `next_page` field. The optional `page` query parameter is a string, and it is set to the `next_page` token from the previous response. Mei sends the first request without `page`, saves the returned token as `NEXT_PAGE`, and asks for the following batch:

```bash
curl "https://api.anthropic.com/v1/skills/$SKILL_ID/versions?page=$NEXT_PAGE" \
    -H 'anthropic-version: 2026-10-21' \
    -H "Authorization: Bearer $ANTHROPIC_API_KEY"
```

She repeats this with each new token. When a response has `next_page` equal to `null`, no more results are available and her loop ends.